`key_file`, `key_secret`, and `kms_key`, all under `agent_identity`, are alternatives for the key that signs agent tokens on a self-hosted Claude Managed Agents server. Exactly one of them is set.

- `key_file` gives the path of a PEM private key.
- `key_secret` names the secret in your secret manager that holds the PEM private key. Leave `secret_store.prefix` off the name.
- `kms_key` points to a key management service. Its `provider` is `aws_kms` or `gcp_kms`. Its `key`, required with `provider`, is the key's ARN for `aws_kms` or the resource name of one key version for `gcp_kms`.